**How to Run the math-olympiad Presentation Pass**

These steps follow presentation_prompts.md, a reference file of the math-olympiad skill in Anthropic's claude-plugins-official repository. They apply only to a proof already verified correct.

1. Start a fresh subagent with no discovery context, meaning it knows nothing of how the proof was found.
2. Paste in the Presentation Pass Prompt together with the verified proof. The prompt tells the subagent not to check the proof but to find its cleanest presentation, since discovery order is almost never reading order.
3. Let the subagent work through six questions in sequence: hindsight shortcuts, overkill, what to cut, lemma granularity, order, and step names.
4. Collect clean LaTeX written in the skill's template.

The preamble is minimal. It keeps Aletheia's environments and uses no `tcolorbox` and no custom colors:

```latex
\documentclass[11pt]{article}
\usepackage[margin=1.25in]{geometry}
\usepackage{amsmath, amssymb, amsthm, mathtools}
\usepackage[shortlabels]{enumitem}
\usepackage{hyperref}

\theoremstyle{plain}
\newtheorem{theorem}{Theorem}
\newtheorem{lemma}{Lemma}
\newtheorem{claim}{Claim}
\newtheorem{proposition}[theorem]{Proposition}

\theoremstyle{definition}
\newtheorem{definition}[theorem]{Definition}
\newtheorem*{remark}{Remark}
```

In the body, `\section*{Problem}` restates the problem exactly, with no paraphrase. Under `\section*{Solution}`, a theorem states the full result, including a "yes", a "no" or a specific value, so that the reader is not kept in suspense. Lemmas that are reused or structurally load-bearing come next, ahead of the main proof, while one-shot verifications are inlined. The main proof then runs in bold named steps and closes with a Conclusion step of one or two sentences:

```latex
\begin{proof}[Proof of Theorem]
\textbf{Step 1: [Descriptive name — what this step accomplishes].}

\textbf{Step 2: [Name].}

\textbf{Step $n$: Conclusion.}
\end{proof}
```